**Why do my transcript entries come back from Postgres with the keys shuffled?**

*I copied the Postgres session store example from the Claude Agent SDK for Python, and the rows I read back don't have their keys in the order I wrote them. Is something corrupting them?*

Nothing is corrupted. `PostgresSessionStore`, the Postgres reference `SessionStore` adapter in the Claude Agent SDK for Python (`examples/session_stores/postgres_session_store.py`), keeps each transcript entry in a `jsonb` column. That Postgres type reorders object keys on read-back: shorter keys come first, then keys are ordered by byte order. The `SessionStore` contract permits this. Keep in mind that the adapter is a reference implementation to copy into your project. It is not packaged with the SDK and not maintained as production code.